# Troubleshooting: a Claude Code hook fires at the wrong times, or never

In a Claude Code hook, the `matcher` field filters when an event triggers the handlers, and a handler's `if` field filters further. These are common mismatches.

**The hook runs on every occurrence despite a matcher.** The event may not support matchers. `Stop` and `UserPromptSubmit` are examples. Claude Code ignores the `matcher` field on such events silently.

**A matcher such as `mcp__memory` never fires.** It holds only exact-match characters, so it is treated as one exact string, and no tool has that name. `mcp__brave-search` fails for the same reason. Append `.*` to the server prefix: `mcp__memory__.*`, `mcp__brave-search__.*`.

**The MCP matcher ends in `.*` and still misses.** Check whether a plugin bundles the server. Those tools carry the plugin name, in the form `mcp__plugin_<plugin-name>_<server-name>__<tool>`. For server key `db` in `my-plugin`, the `query` tool is `mcp__plugin_my-plugin_db__query`, so match `mcp__plugin_my-plugin_db__.*` and use the scoped name in `if` as well.

**A `Bash` matcher skips Monitor activity.** From Claude Code v2.1.314, `Bash` matchers on `PreToolUse` and `PermissionRequest` cover shell commands that Claude starts with the Monitor tool. There are three gaps:

- A Monitor WebSocket watch doesn't trigger the hook.
- A `PostToolUse` hook with a `Bash` matcher doesn't run for Monitor.
- An `if` that names Monitor under a `Bash` matcher lacking Monitor keeps the hook from running.

**The hook runs for Monitor, but `allow` and `updatedInput` do nothing.** This is expected in two setups. Under a `Bash` matcher without Monitor, with `if` absent or naming Bash (as in `Bash(tail *)`), the hook receives a Bash call and both outputs are inert. With a matcher that includes Monitor or is omitted, an `if` naming Bash delivers the Monitor call's own input, yet both outputs remain inert.